A team-level usage chart at a manufacturing company is missing one senior engineer's Claude Desktop activity, although his terminal activity appears under the right teams. Wei, who owns the chart, suspects a broken export.

The cause is a rule in the Claude apps gateway. On Claude Desktop and Cowork telemetry, `user.groups` is the comma-separated list of a user's identity provider groups. The gateway leaves the attribute off, rather than truncating it, in two cases: the list is longer than 255 characters once percent-encoded, or a group name contains a comma or an equals sign. That user's terminal Claude Code sessions still carry the full list.

Wei finds that the engineer is in a group named `Plant Ops, North`. She queries his Desktop and Cowork usage by `user.email` instead. On those exports, `user.email` needs Claude Code v2.1.265 or later on the gateway server.